**Reference card: four Claude Platform cost controls side by side**

| Control | What it acts on | What it does |
| --- | --- | --- |
| Prompt caching | Repeated context | Cuts spend with no loss of quality |
| Effort | One model | Trades intelligence for latency and cost |
| Model choice | The Claude model family | Weighs capability, speed and cost |
| Session budget | One Claude Managed Agents session | Caps spend at a dollar amount |

**Effort stays inside the model.** Lowering it does not switch models, and it affects latency as well as cost. In Anthropic's internal coding benchmark of 134 tasks, run on Claude Managed Agents from October 21 to 23, 2026, Claude Opus 5.5 alone passed 72.1% of attempts at $4.78 USD per attempt at `medium`, its default. At `low` it passed 63.0% at $1.84 USD per attempt. Those costs were token costs at list prices with 5-minute prompt caching and excluded session runtime.

**Model choice moves across the family.** The developer asks how capable each model is, how fast it is and what it costs. The guide "Choosing the right model" (platform.claude.com/docs/en/about-claude/models/choosing-a-model) covers that evaluation. From lowest to highest cost and capability, the newest models that Anthropic measured for its cost and intelligence guide are Claude Haiku 5.5, Claude Sonnet 5.5, Claude Opus 5.5 and Claude Fable 5.2.

**A session budget is a hard limit on money.** It covers a single Managed Agents session, and its amount is given in cents: "500" is $5.

**Prompt caching is the only free win in the table.** The other three rows are tradeoffs, which exchange cost for intelligence.